Exponential backoff, a wait that doubles with each attempt, is the default reconnection strategy of the example Linux Meeting SDK bot in the Zoom plugin (anthropics/knowledge-work-plugins). The bot multiplies `config.reconnect_base_delay_ms` by a power of two derived from the attempt number. It then starts a detached `std::thread` that sleeps for the delay and calls `attemptRejoin()`.

```cpp
// Exponential backoff: 2s, 4s, 8s...
int delay_ms = config.reconnect_base_delay_ms 
               * (1 << (reconnectionAttempt - 1));

std::thread([this, delay_ms]() {
    std::this_thread::sleep_for(std::chrono::milliseconds(delay_ms));
    attemptRejoin();
}).detach();
```